A tutoring app reaches its tenth exchange with a student and sends only the newest question to the Claude Messages API. That request contains nothing about the nine exchanges before it, because no conversation state is carried over between calls. To continue the lesson, the app must place all earlier user and assistant turns in the request's `messages` array, followed by the new question, and do the same on every later call. Using a message thread is the one way around resending the history. This property of the API is called being stateless.